Pinning model inference to one geography is a matter of agent configuration in the Claude Managed Agents beta. You make the choice on the agent, the persisted config that sessions reference, and you can make a different choice for a single session through a per-session override. Rosters of agents are subject to a uniformity rule for this setting. The field that carries this data residency choice is `model.inference_geo`.